**One failure, two alerts, and one failure with none**

An on-call engineer at a publishing house watches background jobs in Claude Managed Agents (beta). She gets paged twice when a job fails, and she heard nothing the day a job could not be created at all.

The jobs are workflow runs, background work that the session's agent starts. The event to watch on the session event stream is the workflow run error event, `BetaManagedAgentsWorkflowRunErrorEvent`. It is emitted when a run meets an error, and also when an error kept a run from being created, which covers her silent case.

The double page has a simple cause. A run that ends with a `result.type` of `error` emits the error event before its `workflow_run.status_ended`, with the same `error`. She can alert on the error event and use `workflow_run.status_ended` only to mark the run as over.